The `deeptools/` folder in the results of nf-core/atacseq 2.1.2 has two subfolders, according to the bio-research plugin's reference in anthropics/knowledge-work-plugins. `deeptools/plotFingerprint/` shows library complexity, and `deeptools/plotProfile/` shows TSS (transcription start site) enrichment. The results directory also contains a `multiqc/` folder, which sits at the same level as `deeptools/`.